No audit trail of Anthropic's key operations exists when the Azure Key Vault behind Claude's customer-managed encryption keys (CMEK) lacks one piece of logging configuration. An administrator preparing the vault should therefore review its diagnostic settings ahead of creating the key and granting Anthropic access. The setting that has to be present is one covering the `AuditEvent` log category.